**JavaScript that runs inside Claude Code**

JavaScript delivered by a plugin and executed within Claude Code, using the permissions of the person who installed it, comes from a component named a mod. The Claude Code sandbox doesn't enclose the processes that this JavaScript starts; they run outside it. The reason is scope: the sandbox and permission rules apply to the tool calls Claude makes, while code that a plugin runs by itself isn't covered by them.